**Which Claude OpenTelemetry spans do you need?**

Claude tracing (in beta as of October 13, 2026) offers two sets of spans, meaning timed steps with a name, kind, status and attributes. Three questions settle which set to collect.

**What do you want to see?** For the view from your application, use SDK spans. The `anthropic` package emits them inside your process: a CLIENT span for each request the SDK sends and an INTERNAL span for each tool that its tool-runner helper executes. For the work inside a request, use API spans. The Claude API emits a SERVER span for the request and INTERNAL spans for the steps within it, covering each model run, each server-side tool such as `web_search`, each context compaction and each Managed Agents turn.

**Where do your requests go?** SDK spans are available on the Claude API, Amazon Bedrock, Google Vertex AI and Microsoft Foundry. API spans are available on the Claude API only. A team that calls Claude through Bedrock, Vertex AI or Foundry can therefore collect the SDK half but not the server-side half.

**What can you configure?** SDK spans arrive through an OTel exporter that you run yourself. API spans take a different route, because they never pass through your process: Anthropic delivers them straight to your observability backend through a destination. A destination consists of the backend's OTLP (OpenTelemetry Protocol) HTTPS endpoint and its auth header, registered once in the Console. Registering it requires the admin role in your Anthropic organization.

On the Claude API the two sets are complementary, so an exporter plus a destination gives both the client view and the server view.